**Who has to test the EDR sensor we run in the Claude Cowork VM, and who's on the hook if it causes trouble?**

Your organization, in both cases. Under the terms of the endpoint detection and response (EDR) integration for Cowork's local virtual machine (beta, Team and Enterprise plans), your organization is responsible for the EDR software. You test it before deployment, then test again whenever Claude or the EDR software is updated. Claims arising from the software are your organization's responsibility, as described in your agreement with Anthropic, and Anthropic isn't responsible for claims that result from a failure to test.